Web search in Claude for Government is off by default. An administrator turns it on under Integrations on the Config page, saves, and then acknowledges how search works. The setting Require approval for each search stays on, so members approve every search.